A developer may want a Claude Managed Agents agent to reply to a user, or to carry on with other work, while a slow tool call is still running. By default that doesn't happen, because the agent waits for the results of its tool calls before it does anything more. The feature that removes the wait is called async tools. It must be requested when the session is created, and a session created without it doesn't have it.